Older models and failed requests on Microsoft Foundry

The help desk at an insurance software vendor has two tickets about Claude Code on Microsoft Foundry. One tester found her session on an older model than expected, and another had a request fail outright. The deployment has no model versions configured.

An unavailable default model can explain both. Without pinning, Claude Code resolves aliases such as `opus` and `sonnet` to a built-in default model ID for the provider, and that model may not be enabled in the user's account yet. On Microsoft Foundry, when the default is unavailable, Claude Code either switches to an older model or the request fails.

The administrator should pin versions by setting the alias variables to models that are available. On Microsoft Foundry a model name is a deployment name:

```bash
export ANTHROPIC_DEFAULT_OPUS_MODEL='claude-opus-4-8'
```

The Fable, Sonnet, and Haiku variables follow the same pattern.